`user-profiles-search-2026-08-30` is the beta header that the Claude API unlink endpoint needs and the revocation request doesn't. The two routes both unlink a Linked billing customer (Claude Platform OAuth, beta) from your back end, and they differ in four ways:

| Detail | Revocation request | Unlink endpoint |
| --- | --- | --- |
| Host | `auth.claude.com` | `api.anthropic.com` |
| Authentication | Your app's client authentication | Your operator service account |
| Beta header | None | `user-profiles-search-2026-08-30` |
| What it ends | One connection or every connection of your app on a profile | Every connection of your app on a profile |